**`session.error` for MCP authentication failures in Claude Managed Agents**

`session.error` is the event through which Claude Managed Agents describes an MCP (Model Context Protocol) authentication failure. It appears when a vault credential, meaning a secret stored in a vault attached to the session through `vault_ids`, is invalid for an MCP server that the agent declares in `mcp_servers`. The invalid credential does not block session creation. The create call succeeds, and the event is where the problem is reported.